The `ant` CLI can take its credential from Google Application Default Credentials, and it does so when using the settings for Claude Models on Google Cloud (Anthropic managed). A single value among project, workspace ID and location brings these settings into play. They win over the active configuration profile, but the Workload Identity Federation environment variables come first. A developer supplies the values on the command line with `--google-cloud-*` flags or in the environment with `ANTHROPIC_GOOGLE_CLOUD_*` variables.